`ChannelMessage.Read.All` and `OnlineMeetingTranscript.Read.All` are the two read permissions of the Claude Desktop Microsoft 365 connector (Claude for Government) that always require administrator approval. The second one lets Claude read meeting transcripts. Both need the **Grant admin consent** step in Microsoft Entra, which approves permissions once for every member of the tenant, regardless of the tenant's user-consent policy. Until that step is done, sign-in fails for every member when either permission is requested.